When a Claude project holds many uploaded files and the answer is expected to be in one of them, the wording of the question can point Claude there. Asking "Based on our Q3 report, what were the top customer concerns?" identifies the Q3 report, which helps Claude narrow its search of the project's knowledge base, the documents uploaded to that workspace. Among the best practices for projects, this technique is known as referencing documents by name.